A task budget (Claude API beta, header `task-budgets-2026-03-13`) resets or continues according to one test: whether the user message contains `tool_result` blocks. If it does, the current agentic turn goes on, even when text is added:

```json
{
  "role": "user",
  "content": [
    { "type": "tool_result", "tool_use_id": "toolu_01", "content": "<npm audit output>" },
    { "type": "text", "text": "Also check the Dockerfile." }
  ]
}
```

If it does not, a new turn starts with a fresh budget. Today, history from earlier turns still counts while it remains in the context.